**Trial log: first budgeted run on Claude Managed Agents**

*Goal.* Confirm that a session budget, the hard dollar cap in Claude Managed Agents, is usable for our pilot, and note what to tell the team.

*Eligibility.* The feature is in beta behind the header `managed-agents-2026-04-01`. We call the Claude API; Claude Platform on AWS and Claude Models on Google Cloud (Anthropic managed) carry the same beta. Our agent runs `claude-sonnet-5-6`, which is supported. The other supported models are `claude-sonnet-5-5`, `claude-sonnet-5`, `claude-sonnet-4-6`, `claude-haiku-5-5`, `claude-haiku-4-5-20251001`, `claude-opus-5-6`, `claude-opus-5-5`, `claude-opus-5`, `claude-opus-4-8`, `claude-opus-4-7`, `claude-opus-4-6`, `claude-opus-4-5-20251101`, `claude-fable-5-2`, `claude-fable-5-1`, `claude-fable-5`, `claude-mythos-5-2`, `claude-mythos-5-1`, `claude-mythos-5` and `claude-mythos-preview`.

*Setup.* We chose five dollars. The amount is in US cents, so the Python SDK call uses `"500"`:

```python
session = client.beta.sessions.create(
    agent=agent.id,
    environment_id=environment.id,
    budget={
        "type": "limit",
        "max_list_cost": {"amount": "500", "currency": "USD"},
    },
)
print(session.id, session.budget.max_list_cost.amount)
```

The printed amount was `500`.

*Reading the spend.* The session and its events report `list_cost`, the spend at public list rates, in whole cents rounded to the nearest cent. The platform enforces the cap against the exact, unrounded total instead. A reported value can therefore be as much as half a cent above or below the figure that decides the pause, and our scripts should not expect the two to match exactly.

*Cleanup.* A session is a stateful resource, with or without a budget, and its transcript persists until we delete it. Managed Agents is not eligible for zero data retention (ZDR); the only exception is self-hosted Managed Agents under Legacy ZDR.